**Q: We resell Claude API access and want Enterprise Frontier Safeguards available to the developers we serve. Is there an agreement involved on our side?**

Yes. Offering Enterprise Frontier Safeguards (EFS) to your end customers involves accepting the EFS terms. End customers are the customers who use Claude through your product or platform, and developers who buy API access from you fit that description. Offering EFS is one of the paths connected to Claude API user profiles, the feature that lets Anthropic distinguish each end customer's traffic so that a restriction or ban can apply to one profile instead of your whole organization.